**Q: 403 with `error="insufficient_scope"` but no `scope` parameter. What does Claude do with that?**

Claude still recognizes it as step-up, meaning a request from your MCP server to re-authorize a signed-in user whose token lacks a scope. With no scopes named in the challenge, Claude runs its normal scope selection, in this order:

1. The discovery-time scope, which is the `scope` parameter on your server's initial `401` `WWW-Authenticate` response
2. The `scopes_supported` value in your protected resource metadata
3. The `scopes_supported` value in the authorization server metadata

To ask for particular scopes, name them in the challenge:

```http
HTTP/1.1 403 Forbidden
WWW-Authenticate: Bearer error="insufficient_scope", scope="orders:write"
```